**The anonymous identifier stored in `~/.claude.json`**

On its first run, Claude Code creates a random identifier and saves it in `~/.claude.json`. It holds no personal information and isn't computed from the Claude account. If that file is deleted, the next run generates a fresh value with no relation to the old one. This identifier is what Claude Code exports as `user.id` on OpenTelemetry metrics and events, and there is no setting for it. The description applies only outside Claude apps gateway sessions. A session signed in to a Claude apps gateway through `/login` reports the identity provider (IdP) subject in that attribute.